**Pre-commit checklist: measuring an edit in Claude tokens with Python**

You have edited `CLAUDE.md`, a file whose text is sent to a Claude model, and the change is not yet committed to git. This checklist shows how many tokens the edit adds or removes, using the Claude API's `count_tokens` endpoint and the Anthropic Python SDK.

1. **Confirm the model ID.** Counts differ by model, so use the ID that inference will use. The script below assumes that inference runs on `claude-opus-5-6`.
2. **Wrap the text in a user message.** The endpoint measures any text placed in the `content` of a `user` message inside `messages`. A short string works, and so does the full text of a file. The answer is in `input_tokens` on the response.
3. **Collect both versions.** Git supplies the last committed copy through `git show HEAD:CLAUDE.md`, and the edited copy is read from disk.
4. **Make two calls.** `count_tokens` is stateless: it keeps nothing from an earlier request. Each version gets a call of its own, and your code does the subtraction.

```python
from anthropic import Anthropic
import subprocess

client = Anthropic()
def count(text: str) -> int:
    return client.messages.count_tokens(
        model="claude-opus-5-6",
        messages=[{"role": "user", "content": text}],
    ).input_tokens

before = subprocess.check_output(["git", "show", "HEAD:CLAUDE.md"], text=True)
after = open("CLAUDE.md").read()
print(count(after) - count(before))
```

5. **Read the sign.** Because the expression is `count(after) - count(before)`, a positive result means that the working copy holds more tokens than the committed one, and a negative result means that it holds fewer.